The Intuit Credit Karma plugin, according to its listing in the Claude marketplace, gives users a breakdown of the key factors affecting their credit score. The listing names six such factors as included in the breakdown: payment history, credit utilization, credit age, credit mix, new credit inquiries, and total accounts.